`client.beta().memory_stores()` manages Managed Agents memory stores in the Anthropic Rust SDK's beta API. `create(MemoryStoreCreateParams)` calls `POST /v1/memory_stores`, and `list(MemoryStoreListParams)` calls `GET /v1/memory_stores`. On `/v1/memory_stores/{memory_store_id}`, `retrieve` uses GET, `update` uses POST and `delete` uses DELETE. `archive` calls `POST /v1/memory_stores/{memory_store_id}/archive`. Awaiting `list` returns `Page<BetaManagedAgentsMemoryStore>`, awaiting `delete` returns `BetaManagedAgentsDeletedMemoryStore`, and every other method returns `BetaManagedAgentsMemoryStore`.

```rust
client.beta().memory_stores().create(create_params).await // MemoryStoreCreateParams
client.beta().memory_stores().list(list_params).await     // MemoryStoreListParams
client.beta().memory_stores().delete(delete_params).await // MemoryStoreDeleteParams
```